**Intuit Developer: an onboarding plugin for Intuit APIs**

Intuit Developer is a plugin listed in the Claude marketplace on claude.com, where an "Add to Claude" link lets a user add it to Claude. Its listing summarizes the purpose in one line: "Build and test integrations with Intuit APIs." The plugin helps developers set up an Intuit API integration while working from an AI-enabled development environment.

Its central job is to guide a user through the onboarding flow that leads to a first QuickBooks API call. According to the listing, that flow includes nine areas:

1. developer authentication
2. workspace selection
3. app setup
4. scope selection
5. OAuth setup
6. sandbox setup
7. API discovery
8. endpoint details
9. first request generation

Three of these terms come from general API practice. OAuth is a standard for authorizing an app's access to a service, a scope is the range of access that an app asks for, and a sandbox is a test environment.

The plugin lists 12 tools in total. Two of them carry the QuickBooks API in their names: `Intuit_quickbooks_api_search` and `Intuit_quickbooks_api_describe`. The other ten begin with the prefix `Intuit_developer_`.

The listing also sets a boundary on the intended use. Intuit Developer is designed for developer onboarding and API setup. It is not designed for managing QuickBooks business workflows or production accounting data.